To get a day's unread Slack, Teams and Gmail messages grouped by topic, sorted by action and answered in brief drafts, a Claude Cowork user with those tools connected can paste in the following text: "Sweep my unread Slack DMs and mentions, Teams activity feed, and Gmail inbox from the last 24 hours. Group everything by topic, not by app. For each topic, tell me whether it needs a reply from me, needs reading, or is just FYI. Draft a reply for everything in the first bucket and keep each to three sentences or fewer." Claude Academy suggests this wording as the message sweep prompt.